Hana, a data analyst, has already added her team's plugin marketplace to Claude Code. A teammate recommends a formatting plugin from it, and she wants to get it with one line in her shell.

The command is `claude plugin install <plugin> [options]`, which installs a plugin from one of her marketplaces. `i` is an alias for `install`, so these two lines do the same thing:

```bash
claude plugin install formatter@my-marketplace
claude plugin i formatter@my-marketplace
```

The `-s, --scope <scope>` flag sets the installation scope, meaning the settings file the command writes to. It accepts `user`, `project`, or `local`. Hana passed no scope, so the install uses the default, `user`. To choose another, she would add something like `-s local`.